**After a 429 from Claude, how long does the PHP library sit there before trying again? I'm new to rate limits and wondered if I need to add a `sleep()`.**

You don't need your own pause for the retries that the Anthropic PHP SDK performs automatically. It picks the wait in one of two ways. If the response includes a `retry-after` header, the SDK waits for the time that the header states. Otherwise it falls back to a short exponential backoff, meaning a brief delay that grows from one attempt to the next. The same rule covers the other retried failures: connection errors, timeouts, 408, 409 and 5xx responses. By default there are two retries at most, and the `maxRetries` request option changes that number.